The rate limit on creating Claude API user profiles governs how fast you can register end customers, not how many you can have: an organization may hold any number of user profiles. Going over the limit produces a `429` error that includes a `retry-after` header. Your Anthropic account team is able to raise the limit, so get in touch with them before registering an existing customer base in bulk.